The commands that delete data from self-hosted Claude Managed Agents can hit the wrong Docker Compose stack when the intended one has a custom project name. As written, they select session volumes labeled with the project `cma-server`:

```bash
docker compose down --remove-orphans -v
docker volume rm $(docker volume ls -q --filter label=cma-server.project=cma-server)
```

Two changes aim them at the right stack. Swap the `cma-server` that follows `project=` for the custom name, and, before running either command, export that name in the variable `COMPOSE_PROJECT_NAME`.